`validate-commit.sh`, the hook script in the example `code-quality` Claude Code plugin from Anthropic's plugin-dev plugin, ends by examining `ISSUES`, a counter increased once for each file whose linter failed. A value greater than 0 produces a JSON `systemMessage` asking for fixes, followed by exit code 1. Otherwise the script reports that the checks passed and exits 0.

```bash
if [[ $ISSUES -gt 0 ]]; then
  echo "{\"systemMessage\": \"Found $ISSUES code quality issues. Please fix before completing.\"}"
  exit 1
fi

echo '{"systemMessage": "Code quality checks passed. Ready to commit."}'
exit 0
```